The use-case-triage skill of the ai-governance-legal plugin (Anthropic's claude-for-legal repository) says that retroactive triages, meaning triages of AI use cases that are already deployed, often surface a superseded entry in the use case registry whose conditions have drifted from current practice. In its view, updating that entry is usually the right follow-up, rather than adding a new row. It adds that when the retroactive classification comes out conditional, the conditions "should be confirmed in place now, not assumed."